**Why a wildcard host isn't accepted for some Claude Code users**

A `*.` wildcard meant to cover every subdomain of an API won't be accepted if your claude.ai organization is on Team or Enterprise and your role is Admin or User. With either role, storing an API key as a network secret on your own Claude Code cloud environment means pairing one secret with exactly one host, for example `api.example.com`. That limit comes from the shorter version of the **Add secret** form, where the single host goes in the field labeled **Host**.